A data engineer at a transit authority has received a zipped bundle of Claude commands from a teammate and wants to try it. She also has an idea for a bundle of her own but hasn't written one before.

Claude Desktop for Claude for Government handles both cases, provided her administrators let users add their own plugins. A plugin is a package that adds capabilities such as skills, slash commands, sub-agents, and hooks. She goes to **Plugins** and clicks **Add**, then either installs the plugin from its `.zip` file or has Claude build one. An uploaded or created plugin is added only on the device she is using, so this step does not put it on her second computer. Uploaded plugins are not controlled by Anthropic, and Claude Desktop shows a notice reminding her to install only plugins she trusts.